Administrators usually don't have to repeat their own MCP servers in a Claude Code allowlist. A server provided through the `managedMcpServers` managed setting loads without an `allowedMcpServers` entry. For a server deployed in the `managed-mcp.json` file, the answer depends on environment variable expansion: with `${VAR}` references confined to `env`, or none at all, the allowlist check is skipped, while a reference elsewhere in the entry's values removes that exemption. Skipping the allowlist is separate from the denylist check that precedes it.